To see how an individual eval case scored from round to round while hill-climbing a Claude-powered app, a per-case view is needed. The report builder, whether full or lite, derives one: every round gets a column, and the values are each case's mean on the primary metric. That table is found in the loop's working directory at `trajectory/scores.tsv`.